**Getting browser work done from Claude Code**

Reading console logs, filling a form, and testing a page are tasks that Claude can perform in your browser through Claude in Chrome. In Claude Code, the skill that hands Claude such a task is `/claude-in-chrome [task]`. It can be used under either of two conditions: the session has Chrome integration enabled, as when started with `claude --chrome`, or Claude Code is able to offer the extension for installation. Adjusting Claude in Chrome settings takes a separate command, `/chrome`.

```
/claude-in-chrome read the console logs on the login page
```